Async tools, the Claude Messages API feature for answering a slow tool call right away and sending its result later, are offered only on select Claude models. Each platform has its own list. The Claude API supports 14 models, while Amazon Bedrock, Claude Platform on AWS, and Microsoft Foundry (hosted on Azure) each support fewer. Claude Opus 5.6 shows the difference: it has async tools on the Claude API and on Claude Platform on AWS, but it isn't listed for Microsoft Foundry (hosted on Azure).